**Memo to a Web Agency's Developers: Adding Claude to PHP and Ruby Sites Through Google Cloud**

Our next two projects, a PHP storefront and a Ruby booking app, will call Claude Models on Google Cloud (Google managed). Here is what you need to know before starting.

**Who runs it.** Google is the operator, and the service is part of Google Cloud's Agent Platform. Google Cloud has two offerings for Claude, so use the full name in tickets to avoid confusion.

**How familiar it is.** If you have written a Messages API request, you will recognize nearly everything. The two main differences are that the endpoint URL names the model and that a cURL request passes `anthropic_version` in the body. The Anthropic SDK takes care of both.

**PHP storefront.** Composer installs the SDK together with Google's auth package, and the class to use is `Anthropic\Vertex\Client`.

```bash
composer require anthropic-ai/sdk google/auth
```

**Ruby booking app.** Add two gems, then use `Anthropic::VertexClient`.

```bash
bundle add anthropic
bundle add googleauth
```

The Google package is spelled `google/auth` in PHP and `googleauth` in Ruby. Both SDK clients authenticate with Application Default Credentials, so you might have to run `gcloud auth application-default login` on your machine.

**A tool to skip.** Some of you asked about trying prompts with the `ant` CLI. It doesn't support Claude Models on Google Cloud (Google managed). For experiments, write a short SDK script or send a cURL request.